**Q: I thought only an admin could turn off bypassPermissions mode in Claude Code, through managed settings. Is that right?**

No, managed settings are just one of four places. The key that turns off bypassPermissions mode, one of Claude Code's permission modes, is `permissions.disableBypassPermissionsMode`, and it can go in any settings file.

You can set it for yourself in the user file, `~/.claude/settings.json`. It is equally valid in the project file, `.claude/settings.json`, and in the local file, `.claude/settings.local.json`. An organization can also include it in the managed settings that it deploys. You don't need an administrator to use the key in your own files.